**Q: I figured the `k12-lesson-differentiation` skill just can't make something like a slide deck or poster on the Word path. True?**

A: Not quite, because there is a fallback, allowed as an exception only. If the user explicitly asks for an artifact or layout the bundled renderer cannot express, such as a different document type, a landscape poster or a slide deck, the skill has Claude write generation code from scratch for that artifact. The content still comes from the same `differentiation.json`, especially its `shared` block of content registered once, so the new artifact stays consistent with the others. Claude is told to let the user know this path is slower. On the canvas, such artifacts are simply more artboards.